**`insufficient_scope` from a protected MCP server**

`insufficient_scope`, returned with a `403` for every token, means the token's `scope` claim lacks the scope a Model Context Protocol (MCP) server requires, which is `mcp:tools` in the MCP authorization guide's examples. The cause can be the token's format. Some authorization servers use a claim such as `scp`, or an array instead of a string, so change the code that reads the claim. If the token uses a shorter name than clients request, convert it to the full name in that same code.